**Claude in Microsoft Foundry: hosting, controls and roles**

Claude models are generally available in Microsoft Foundry, hosted on Azure, according to an announcement in Anthropic's changelog. The arrangement is easiest to understand by separating the controls a customer uses from the party that runs the model.

On the customer's side, the controls are Azure's. Teams authenticate, handle billing and apply governance with the same Azure mechanisms they already work with. Anthropic's summary of the release puts it this way: "Claude models now run hosted on Azure, with Azure authentication, billing, and governance, and a US data zone."

The model itself is run by Anthropic. Inference is the computation by which a model produces output from a request, and for Claude hosted on Azure in Foundry, Anthropic operates it. Anthropic also holds the role of data processor. The phrase "hosted on Azure" and the statement that Anthropic operates the inference describe the same offering, and both hold at once.

Foundry has a second option, called hosted on Anthropic. Customers who knew the earlier Foundry preview have already met it, because hosted on Anthropic is what that preview was. Anthropic directs customers to it in two cases. The first is a need for the full set of Claude API features. The second is a need for a Claude model that has not yet arrived on Azure. Either condition alone is reason to choose it.